**I have a Google Cloud project and a workspace ID for Claude. Can I give them to `ant` as flags, or is it env vars only?**

Both forms work for Claude Models on Google Cloud (Anthropic managed). The `ant` CLI needs the project and the workspace ID, as either flags or environment variables:

```sh
ant --google-cloud-project <project> --google-cloud-workspace-id <workspace-id> models list

# or
export ANTHROPIC_GOOGLE_CLOUD_PROJECT=<project>
export ANTHROPIC_GOOGLE_CLOUD_WORKSPACE_ID=<workspace-id>
```

Skip `ant auth login`, which doesn't apply to this platform. Also watch for other credentials, since they can outrank the Google Cloud settings: `ANTHROPIC_API_KEY`, `ANTHROPIC_AUTH_TOKEN`, a profile named by `--profile` or `ANTHROPIC_PROFILE`, and Workload Identity Federation variables all come earlier in the order. `ant auth status` shows which source won.